**`install_count` in Get Plugin Usage**

`install_count` appears on rows from the Claude API's Get Plugin Usage endpoint (`/v1/organizations/analytics/plugins`), and its type is number or null. The value is the number of distinct users who installed the plugin on the requested day, so it measures people rather than install events. When the request uses date-range mode through `starting_date`, `install_count` describes the requested window. There it is recomputed as an exact distinct count and is never a sum of the per-day values.